**Q: Our org uses Claude through a cloud provider instead of api.anthropic.com. Can we still change a telemetry destination's settings over the API?**

Yes, if you're on Claude Platform on AWS or on Google Cloud (Anthropic managed). The Claude API's Update a Telemetry Destination endpoint, POST `/v1/organizations/telemetry_destinations/{destination_id}`, can be called through both. A telemetry destination is the OTLP/HTTP endpoint that receives your organization's OpenTelemetry spans.

What differs is the base URL and the authentication. Claude Platform on AWS uses the host `aws-external-anthropic.$AWS_REGION.api.aws` and signs requests with AWS SigV4. Google Cloud uses `claude.googleapis.com`, with a project path in front of the API path, and a bearer token from `gcloud`. The direct Claude API uses `api.anthropic.com` with your Anthropic API key as the bearer token.